**A failure that clears when the minute turns**

If MCP calls that need a fresh access token start failing in Claude Managed Agents and recover the following minute, the organization may have exceeded a per-minute ceiling. Anthropic signs only so many grants each minute for one organization. The grants being counted are workload authorization grants (beta), the short-lived JWTs that identify an agent and its organization to an MCP server's authorization server.